**Reading an earlier version of a Transcript or Safety Case file**

Looking back at a previous version of a Transcript or Safety Case file takes more than the base read permissions of `s3:GetObject`, `s3:ListBucket`, and `kms:Decrypt`. Two further permissions are needed, scoped just as narrowly, to `transcripts/` and the review prefixes (`review-cases/`, `review-responses/`, `review-summaries/`, and `review-notices/`). For an Amazon S3 bucket that serves as customer-owned storage in the Enterprise Frontier Safeguards (EFS) beta, those IAM permissions are `s3:ListBucketVersions` and `s3:GetObjectVersion`.